Coaches using a youth-soccer scheduling app can choose, from a settings dropdown, which Claude model sorts parent messages into topics. The developer wants the dropdown to offer only Claude 5-generation Opus, Sonnet and Haiku models that can return the fixed JSON shape the inbox screen expects.

That shape comes from structured outputs on Claude Platform, where a JSON schema goes out with the request and Claude's response follows it. Seven models of this group support the feature. On the Opus side they are `claude-opus-5`, `claude-opus-5-5` and `claude-opus-5-6`. On the Sonnet side they are `claude-sonnet-5`, `claude-sonnet-5-5` and `claude-sonnet-5-6`. The Haiku entry is `claude-haiku-5-5`. With the Python SDK, the coach's selection becomes the `model` argument of `client.messages.parse()`, and the Pydantic class describing the topic fields is passed as `output_format`.